**Q: We have one federation rule on Claude Platform and several service accounts. My plan is to change `ANTHROPIC_SERVICE_ACCOUNT_ID` per job so each one runs as a different account. That works, right?**

No, that variable doesn't pick the account. In Workload Identity Federation (WIF), where a workload exchanges its identity provider's JWT for an Anthropic token, the federation rule has a target service account, and the rule alone decides which account the minted token acts as.

The `ANTHROPIC_SERVICE_ACCOUNT_ID` variable read by the Anthropic SDK is optional, as is the matching `service_account_id` field in the `POST /v1/oauth/token` body. You can leave both out. If you do supply one, its value must be the `svac_...` ID of the rule's own target service account, so pointing it at a different account is not a valid way to switch identities.